Compression of Claude API OpenTelemetry deliveries uses gzip, and the requests announce it with this header:

```
Content-Encoding: gzip
```

A destination (the OTLP endpoint that receives the spans) can lose compression for a while. If it answers a compressed request with `400`, `406`, `415` or `422`, the API immediately resends those spans uncompressed and then usually skips compression on later requests to that destination for about a day.